**Q: How does RAG with Claude work, mechanically?**

Retrieval Augmented Generation (RAG) has two phases. The first is a preprocessing step, in which you break the document into smaller pieces called chunks. A financial report, for example, might be split into chunks such as "Auditor's Report", "Key Performance Indicators" and "Market Data".

The second phase happens for each user question. Your application finds the chunks that are relevant to that question and includes only those in the prompt to Claude, together with the question itself. The other chunks stay out of the prompt. Because the selection depends on the question, two questions about the same report can produce prompts that contain different chunks.